With `max_uses`, a developer limits how many times one Claude API request can consult the advisor model through the advisor tool (beta). The advisor is the higher-intelligence model that guides the request's executor model. The field is optional, and the count applies per request:

```json
{"type": "advisor_20260301", "name": "advisor", "model": "claude-opus-5-5", "max_uses": 3}
```

Once the cap is exceeded, the `content` of the `advisor_tool_result` block is this error object:

```json
{"type": "advisor_tool_result_error", "error_code": "max_uses_exceeded"}
```